On her first week at a small software shop, a junior engineer is told to fill in the two credentials that the team's Mac meeting app uses for signing, and she doesn't know where they live. The macOS Meeting SDK reference in the Zoom plugin, part of Anthropic's knowledge-work-plugins repository, names both. `ZOOM_SDK_KEY` is the SDK signing identity, and `ZOOM_SDK_SECRET` is the server-side signing secret. Each one is marked as required, so she can't leave either blank.

Both values come from one place: Zoom Marketplace -> Meeting SDK app -> App Credentials. She opens the team's Meeting SDK app in Zoom Marketplace, goes to App Credentials and copies the two values. The same reference says to keep signing on the backend, which matches its description of the secret as server-side.